**Q: We stay under the general Claude Compliance API rate limit, so pulling remote session transcripts can't get throttled, right? And which permission do we need?**

That assumption misses a second limit. Both remote session endpoints, `GET /v1/compliance/apps/sessions/remote` and `GET /v1/compliance/apps/sessions/remote/{session_id}/messages`, count against the shared Compliance API rate limit and also against a separate request budget specific to these endpoints. Your client needs to account for both, and it should be ready for 429 Too Many Requests responses.

For permissions, the Compliance Access Key must carry the `read:compliance_user_data` scope, whether you are listing remote sessions or fetching a transcript. These endpoints are available only to Claude Enterprise organizations.